# Build it: a trip-planning script on Claude Opus 5.6 with error reporting

The script below uses the Claude TypeScript SDK to hold a multi-step planning conversation. It has two layers: a `chat()` function that owns the history and a caller that reports failures.

`chat()` enables compaction, the beta feature (Fable / Mythos 5/5.1/5.2, Opus 4.6+, Sonnet 4.6+) that summarizes earlier context server-side. It pushes the user turn, makes the beta call, pushes the whole `response.content` as the assistant turn so that any `compaction` block is kept, and returns the text. The request options never change from turn to turn, because compaction starts on its own when the context gets large.

```typescript
import Anthropic from "@anthropic-ai/sdk";

const client = new Anthropic();
const messages: Anthropic.Beta.BetaMessageParam[] = [];

async function chat(userMessage: string): Promise<string> {
  messages.push({ role: "user", content: userMessage });
  const response = await client.beta.messages.create({
    betas: ["compact-2026-01-12"],
    model: "claude-opus-5-6",
    max_tokens: 16000,
    messages,
    context_management: { edits: [{ type: "compact_20260112" }] },
  });
  messages.push({ role: "assistant", content: response.content });
  const textBlock = response.content.find(
    (b): b is Anthropic.Beta.BetaTextBlock => b.type === "text",
  );
  return textBlock?.text ?? "";
}

try {
  console.log(await chat("Plan five days in Lisbon"));
  console.log(await chat("Swap day three for a trip to Sintra"));
} catch (error) {
  if (error instanceof Anthropic.BadRequestError) {
    console.error("Bad request:", error.message);
  } else if (error instanceof Anthropic.AuthenticationError) {
    console.error("Invalid API key");
  } else if (error instanceof Anthropic.RateLimitError) {
    console.error("Rate limited - retry later");
  } else if (error instanceof Anthropic.APIError) {
    console.error(`API error ${error.status}:`, error.message);
  }
}
```

In the caller, a bad request lands in the `BadRequestError` branch and an invalid key in the `AuthenticationError` branch. Rate limiting arrives as `RateLimitError`, which calls for a retry later. `APIError` sits at the bottom since all three classes extend it and an earlier test for it would match them too. Its typed `status` field goes into the log line for every remaining API failure.